**Getting a finished design out and keeping a copy**

Gustavo works at a small agency and has finished an event landing page in Claude Design. He has been taking screenshots to send to the client, and he also wants a copy for the agency's archive and a way to pass the work to his developer.

Screenshots aren't needed, because Claude Design supports export to four formats: HTML, PDF, PNG, and ZIP. Gustavo can send the client a PDF or PNG and export another copy in whichever of these formats suits the archive.

For the developer, Claude Design supports hand-off to Claude Code. It can also send designs to partner tools, which are listed in the Claude Help Center article "Get started with Claude Design." Claude Design is available on Free, Pro, Max, Ultra, Team, and Enterprise plans.